The Probe SDK Preflight Readiness Gate is a use case in `zoom-general`, the cross-product reference skill of the partner-built Zoom plugin in Anthropic's knowledge-work-plugins repository. It adds browser, device and network diagnostics, along with a readiness policy, before Zoom Meeting SDK or Video SDK joins. The `probe-sdk` skill is needed, combined with either `zoom-meeting-sdk` or `zoom-video-sdk`.